Chloé's media company keeps its AI workloads in a Google Cloud project and wants editors to use Claude in PowerPoint against that project. The Vertex AI direct path of the Claude for M365 add-in fits: it authenticates through Google OAuth and calls Vertex AI directly. As network lead, she adds these domains to the always-required third-party (3P) ones:

- `accounts.google.com` for the Google OAuth consent screen
- `oauth2.googleapis.com` for token exchange and refresh
- `aiplatform.googleapis.com`, the global inference endpoint
- `<region>-aiplatform.googleapis.com`, the regional inference endpoint, with `<region>` replaced by her GCP region

Her deployment uses region `eu`, which brings in one more requirement. With region `us` or `eu`, Vertex AI direct also needs the multi-region inference endpoints `aiplatform.us.rep.googleapis.com` and `aiplatform.eu.rep.googleapis.com`.